**Returning images or files from a custom tool**

A function that Claude calls through the Claude Agent SDK can send back more than text. To return an image or a file, the handler uses a block of type `image` or `resource`. These are two of five block types, the others being `"text"`, `"audio"` and `"resource_link"`. Whatever the type, the blocks go into the same required field of the handler's result in Python and TypeScript: the `content` array.